**Q: I'm new to Anthropic's commerce-agents repo. Where does my own catalog and order system plug in?**

It plugs in through two backends. Claude Commerce Agents, Anthropic's GitHub repository anthropics/commerce-agents, contains a shopping agent that a business embeds in its app for customers and a merchant agent that staff use to run the back office. `StorefrontBackend` and `MerchantBackend` translate your systems into the records those agents read. To learn what each method must do, read the method docstrings in each role's `backend.py` and `types.py`, because those docstrings are the contract. If you would rather study working code first, the retail and telecom examples in the repository show all of it running.